`policy_network_get` and `policy_network_update` are the network policy tools in the Sprites MCP server. They are listed among the tools of Sprites, the Claude marketplace plugin through which Claude can manage a user's sprites. The listing defines a Sprite as a persistent Linux computer, hardware-isolated and meant for executing arbitrary code.

```
policy_network_get
policy_network_update
```